A tester running a long, screenshot-heavy session through AWS notices that most older images suddenly vanish from the history at once. In the computer-use-best-practices demo in anthropics/claude-quickstarts, this is a deliberate guard.

Vertex and Bedrock impose a cap on request-body size that the first-party Claude API does not. To stay under it, the demo enforces a conservative threshold inside its image pruner, the component that replaces old screenshots with placeholders. The threshold is 18 MB on Vertex and 11 MB on Bedrock.

When the serialized message list exceeds that size, the pruner does two things. It force-prunes down to `cfg.image_prune_min` images, and it resets the interval cycle, the schedule by which the kept-image count steps up and drops back. Subsequent turns therefore start small. The tester's session on Bedrock crossed the 11 MB figure.